Rosa maintains a Model Context Protocol (MCP) server for a freight logistics firm. She needs behavior for handling customs paperwork that only her industry cares about, and she has been wondering whether she must lobby to get it written into the core MCP specification.

She does not have to. MCP extensions exist for this: they are optional additions to the specification that define capabilities beyond the core protocol. An extension can hold functionality that is modular, meaning a distinct feature such as authentication; specialized, such as industry-specific logic; or experimental, meaning a feature being incubated for possible inclusion in the core. Rosa's customs logic falls under the specialized kind, so defining it as an MCP extension fits her goal, and the core protocol stays as it is.